**`sandbox.credentials.preset`**

This Claude Code setting chooses whether sandboxed commands can read common credential locations, such as `~/.ssh` and `~/.aws`. It is a string, it can be set in user settings (`~/.claude/settings.json`) or in the managed settings an organization deploys, and it requires Claude Code v2.1.341 or later. The default value, `"standard"`, hides the locations. Two exceptions apply: `filesystem.allowRead` can open a hidden location again, and some Claude Desktop sessions leave the locations readable even when `"standard"` is set.